**Q: Doctrine of equivalents in the ip-legal fto-triage skill: flagged after the literal chart, not decided. Correct?**

Correct. The freedom-to-operate triage skill in Anthropic's claude-for-legal repository makes the doctrine of equivalents (DOE), which asks whether a product feature is equivalent to a claim element it doesn't literally meet, a separate pass. Claude is to chart literal infringement first. Then, for any element marked "no," it notes whether a DOE read is plausible, looking at insubstantial differences or function-way-result. The skill has Claude flag this analysis as requiring attorney judgment, because prosecution history estoppel and claim vitiation are common bars to an equivalents argument and the triage does not adjudicate them.